**`all_subtasks[:MAX_TOTAL_SUBTASKS]` and the `dropped` count**

`all_subtasks[:MAX_TOTAL_SUBTASKS]` keeps the first allowed subtasks of a single call to Workflow, the custom subagent fan-out tool in Anthropic's Python orchestration mode example for the Claude API. The remainder is counted in `dropped`. Overflow is not an error: the function still returns `False` for its error flag, with a leading note that gives the number skipped and requests another Workflow call.

```python
dropped = len(all_subtasks) - len(subtasks)
if dropped > 0:
    joined = (
        f"(note: {dropped} subtasks beyond MAX_TOTAL_SUBTASKS={MAX_TOTAL_SUBTASKS} were not "
        "run; rerun them in a follow-up Workflow call)\n\n" + joined
    )
return joined, False
```